For a year-end retrospective, an analyst at a bicycle maker charts how an employee-built Claude add-on spread through the company. One team appears to have received it in November, though its members recall using it since spring.

The chart uses `granted_at` from the Plugins API's list of shares, the records of who a member-owned plugin's owner shared it with. That field starts as the time the share was given. If the owner later changes the share in claude.ai, `granted_at` becomes the time of that change, which could explain the November date. The chart's axis is safer labeled "given or last changed".

`GET /v1/organizations/plugins/{plugin_id}/shares` orders results by `granted_at` descending, so the newest entry comes first and a timeline needs the order reversed. The endpoint serves Claude Enterprise organizations and takes an Enterprise Admin API key with `read:plugins`.